**What a canceled response looks like in a transcript**

Suppose a client running a local Claude Code session cancels a request after part of the reply has streamed. A Claude Enterprise organization retrieving that transcript through the Compliance API will not find the partial text, because a response interrupted before completion isn't captured. A closed connection has the same effect. The assistant message appears with an empty `content` array and provenance type `content_unavailable`. Its `provenance.reason`, a value never used on user turns, is `client_aborted`.